An engineering manager is nervous that installing an AI incident assistant might start waking her staff at night before anyone has checked its judgment. Anthropic's On-Call Kit (anthropics/oncall-kit) stages its setup to prevent this. It has five gated phases: Phase 0 Discover, Phase 1 Mine, Phase 2 Interview, Phase 3 Validate and Phase 4 Install. Each gate is a hard stop where Claude delivers the phase's output and then waits for a human to sign off. Nothing activates before Phase 4. After installation comes shadow mode, a trial in which Claude's diagnoses go to a review channel until they prove reliable. Nothing pages anyone until shadow mode is over. So her team approves the tool map, the drafts, the policy file and the validation results before any routine (a standing task in Slack) goes live.